**Q: My understanding of the advisor tool is that the model running the request can't rank above the model advising it. Do I have that right?**

Yes. The executor, meaning the model on the request, has to sit at or below the advisor. The advisor tool is a server tool, in beta as `advisor-tool-2026-03-01`, that lets the executor consult an advisor model mid-turn, within the same request.

In `04_advisor.py`, from the Building blocks workshop in `anthropics/cwc-workshops`, Haiku 5.5 is the executor. It has one server tool, `advisor`, backed by Opus 5.5. At the judgment call Haiku 5.5 consults Opus 5.5, then writes the plan itself. The README suggests changing `EXECUTOR` to `claude-sonnet-5-5` as an alternative.